**I'd like to reconstruct how a session was configured (system prompt, tools, MCP servers) from its Compliance API transcript. Feasible?**

The transcript doesn't give you that configuration. In Anthropic's Compliance API, tool definitions and MCP server configuration are omitted from session transcripts, and this holds for local sessions (on users' machines) and remote sessions (in the cloud) alike. Tool activity is included, so you can see tools being used without seeing how they were defined.

Local session transcripts have two further omissions. The system prompt is not returned, and a marker message stands in for it. Citation metadata on `text` blocks is also left out. What remains for your review is the user prompts, the assistant responses, and the tool activity.